**Briefing: the limits of the reg-gap-analysis skill**

*Subject:* what the reg-gap-analysis skill in the privacy-legal plugin (Anthropic's claude-for-legal repository) leaves to people and to other tools.

*Monitoring.* The skill is the manual version of regulation-to-policy gap analysis. It runs when someone points it at a change and does not track regulatory developments proactively. Teams that want monitoring are referred to the regulatory-legal plugin, which, if installed, watches feeds and triggers the analysis automatically when something changes. Input also arrives from inside privacy-legal: inconsistencies with the privacy policy that are flagged while generating a privacy impact assessment (PIA) enter the analysis as known gaps.

*Thin research.* A rule named "No silent supplement" governs queries about a regulation, guidance document or enforcement action. When Westlaw, a regulator database or a firm platform, whichever is configured, yields few or no results, Claude's instruction is to report the findings and halt. Web search and model knowledge are not to be substituted unless Claude asks first, and a lawyer decides whether lower-confidence sources are acceptable.

*Interpretation.* Unclear regulatory text does not get an authoritative reading. The skill has Claude set out the possible readings, say which is conservative, and suggest outside counsel if the point is material.

*Implementation.* Fixes are planned, not carried out.

*Next steps.* The output ends in a decision tree defined under `## Outputs` in the plugin's CLAUDE.md configuration file. Five branches come by default (draft the X, escalate, get more facts, watch and wait, something else), and the skill describes them as "a starting point, not a lock-in." Claude tailors them to the analysis just produced, and the choice belongs to the lawyer.